**Our cleanup job fires `user.interrupt` at every Managed Agents session and then looks for it in the event list to confirm. It fails on sessions that ran out of budget. Bug?**

That is the expected behavior in Claude Managed Agents (beta). When a session is paused at its budget, with all threads paused at the cap, a `user.interrupt` is accepted but does not appear in the event list. It stops no thread either, because every thread is already paused. Your job should not wait for it to be listed in that state.

The interrupt doesn't get the session moving again: changing or removing the budget does that. It can still have one effect. If the session has open workflow runs, the interrupt can pause them, and a run paused that way doesn't resume on a budget change.